Following an older internal how-to, Mei looks for the switch that makes a tool run in the background, but the MCP Inspector doesn't offer it for her new data-export server. The server runs the 2026-07-28 revision of MCP.

Nothing is missing. On a modern-era (2026-07-28) connection, the Inspector has no **Run as task** control, because task creation is server-directed. The server decides, request by request, whether `tools/call` returns a `CreateTaskResult`. Mei simply runs the tool and inspects the response in the Protocol or Network tab. If it shows `resultType: "task"`, the server chose to create a task for that call. The control she remembers belongs to legacy-era connections, those using the protocol from before 2026-07-28. On modern connections tasks come from the `io.modelcontextprotocol/tasks` extension, which the server must advertise for the **Tasks** tab to appear.